Inside a knitting-pattern generator written in Python sits a forty-line class that stitches streamed text pieces into a message and tracks block positions by hand. Its maintainer would like to delete it.

The Python SDK for Claude Managed Agents (beta, header `managed-agents-2026-04-01`) includes a helper for that job, `accumulate_managed_agents_event`. It takes the prior snapshot first and the stream event second. From `event_start` and `event_delta`, the live preview events sent when a stream opts in with `event_deltas=["agent.message"]`, it builds an `agent.message` snapshot and handles the content-block `index` itself.

The Python helper does not key snapshots by event ID, so the app keeps a dictionary for that:

```python
previews: dict[str, BetaManagedAgentsAgentMessageEvent] = {}

# on event_delta
preview = accumulate_managed_agents_event(previews.get(event.event_id), event)
if preview is not None:
    previews[event.event_id] = preview
```

Snapshots are a best-effort display aid. The buffered `agent.message` replaces them and is the version to keep.